Olu starts Claude Code through a small wrapper script that first exports a handful of values his test suite reads. Whenever he forgets the wrapper, the tests that Claude runs fail for lack of them. The `env` setting replaces the script. It sets environment variables for every session and its subprocesses, so the processes a session starts receive them too.

`env` can go in any Claude Code settings file. Variables that belong to one codebase fit the project file `.claude/settings.json` or the local file `.claude/settings.local.json`. The user file, `~/.claude/settings.json`, accepts the key as well, and an organization can include `env` in the managed settings it deploys. Olu moves his variables into the project file and deletes the wrapper.